**Q: My job has only 20,000 Claude requests, but each carries images. Am I safely inside the batch limit? Also, how long are the outputs kept?**

The request count alone doesn't settle it. A single batch in the Message Batches API holds up to 100,000 requests or 256 MB, so 20,000 large requests can pass the count limit and still exceed the size limit. If they total more than 256 MB, divide them among several batches.

Results can be retrieved for 29 days. That period is counted from the batch's creation, not from the time processing ends, so a batch that takes a day to finish has already used one of those days. Save anything you need long term in your own storage before the window closes.